**Q: Removed a deployment from our Microsoft Foundry resource. It's still in users' Claude for Outlook model menu. Why?**

On Foundry direct, the connection path where the add-in calls your Microsoft Foundry resource directly, the Claude for Outlook model menu shows what the add-in found when the user signed in. A deployment removed since then stays in the menu until that user signs in again.

In the meantime, a user whose selected model fails can choose another model in the menu. Before asking people to sign in again, warn them that logging out deletes saved Outlook conversations. Make sure a supported model remains deployed under its default name, such as `claude-opus-4-8`, because Outlook needs Claude Opus 4.7 or later, or Claude Sonnet 5 or later.